**Decision guide: when can a deadline be marked `filed` in the ip-legal portfolio register?**

`/ip-legal:portfolio --update` is Mode 4 of the portfolio skill in the ip-legal plugin of Anthropic's claude-for-legal repository. It contains a consequential-action gate, a confirmation step that comes before a maintenance filing or fee payment is recorded.

**Is a filing or payment being recorded?** If not, the gate does not apply. Status refresh, report generation and surfacing upcoming deadlines all proceed without it.

**What role does the user hold?** The skill tells Claude to read `## Who's using this` in `~/.claude/plugins/config/claude-for-legal/ip-legal/CLAUDE.md`. When the Role is Non-lawyer, Claude asks the confirmation question.

**Has the filing been confirmed?** Confirmation can come from the attorney or foreign associate who actually made the filing, or from USPTO TSDR, WIPO Madrid Monitor or the relevant registry.

- *Yes:* proceed. Claude is not to set a deadline's `status` to `filed` past the gate without an explicit yes.
- *No:* do not record it as filed yet. Bring the attorney the asset ID, jurisdiction, deadline type, what the IP management system shows, what you believe was filed and when, and the source of that belief.

**No attorney to ask?** The skill names the professional regulator's referral service as the fastest starting point: the state bar in the US, the SRA or Bar Standards Board in England & Wales, the Law Society in Scotland, Northern Ireland, Ireland, Canada or Australia, or the local equivalent.

The skill gives its reason for the gate. A §8 declaration, §9 renewal, patent maintenance fee payment or international annuity may be recorded wrongly through a missed due date, wrong entity size or wrong specimen of use. In that case the deadline doesn't move, and the asset can still lapse.